**I've been archiving Anthropic's "key revoked" emails, since it's the customer's key and they'll have gotten their own copy. Reasonable?**

That assumption is usually wrong. When an encryption key is revoked or disabled, or a bucket fails its daily check, Anthropic usually emails the organization that offers Enterprise Frontier Safeguards (EFS), which is you, and not your customer. If you archive the message, the customer may never hear about the problem. Pass the news to the customer who holds that key or bucket, so they can fix the failure in their cloud account. The email also shouldn't be your only signal: ask customers with their own bucket to check that new objects keep arriving.